**Replacing a deprecated Zoom app with Server-to-Server OAuth**

To retire a deprecated JWT app from Zoom Marketplace, a developer starts by creating a Server-to-Server OAuth app and requesting the scopes that the old app had. Code that generated JWT tokens is then switched to the OAuth token endpoint. Every endpoint gets tested, and the JWT app is deleted as the fifth and final step. This sequence is the JWT migration procedure in the Zoom plugin's authentication-flows guide, in Anthropic's knowledge-work-plugins repository.